Model fallback, on self-hosted Claude Managed Agents, lets your server ask for a fallback model on your behalf when a turn is refused. A fallback model is another model that takes over a request after a safety classifier declined it, and a refusal here is that decline, which ends the turn and idles the session. The condition to remember is the deployment type: this server-requested fallback applies to the self-hosted form of Claude Managed Agents.